**`UserPromptSubmit` hook (Claude Agent SDK)**

`UserPromptSubmit` is a Claude Agent SDK hook event that fires when a prompt is sent. Hooks are callbacks attached to specific points in the agent loop, the cycle in which Claude evaluates a prompt, calls tools and processes their results. The common use of `UserPromptSubmit` is to inject additional context into prompts. Both SDK languages, Python and TypeScript, include this event.